# How to turn on distributed tracing in Claude Code (beta)

Claude Code can export OpenTelemetry spans that connect a user prompt with the API requests and tool executions that follow from it. The feature is in beta and stays off until you enable it.

**1. Set both switches.** Tracing needs `CLAUDE_CODE_ENABLE_TELEMETRY=1` together with `CLAUDE_CODE_ENHANCED_TELEMETRY_BETA=1`. The alternative name `ENABLE_ENHANCED_TELEMETRY_BETA` works for the second one.

**2. Pick a destination.** `OTEL_TRACES_EXPORTER` accepts a comma-separated list of exporter types, such as `console` and `otlp`. The value `none` disables trace export.

**3. Point at your collector.** Traces use the same common OTLP settings as the other signals for endpoint, protocol, headers and mTLS, so a machine that already exports metrics over OTLP can keep those values.

```bash
export CLAUDE_CODE_ENABLE_TELEMETRY=1
export CLAUDE_CODE_ENHANCED_TELEMETRY_BETA=1
export OTEL_TRACES_EXPORTER=otlp
export OTEL_EXPORTER_OTLP_PROTOCOL=grpc
export OTEL_EXPORTER_OTLP_ENDPOINT=http://localhost:4317
export OTEL_TRACES_EXPORT_INTERVAL=1000
claude
```

**4. Adjust the batch timing if you want to.** Spans leave in batches. `OTEL_TRACES_EXPORT_INTERVAL` sets the gap between batches in milliseconds and defaults to 5000. The example shortens it to one second.

If your machine has managed settings, be aware that Claude Code may strip per-signal credentials and endpoints that a developer set, and it does so at startup. A traces-only endpoint exported in your shell might therefore not be the one in effect.